**Q: I've got a Plugin version from a while back marked `contained`. I uploaded what I'm pretty sure are identical files today and got `privileged`. Is one of them wrong?**

Both can be correct for their time. The Plugins API, which serves Claude Enterprise organizations, normally works out `reach` (how far a version reaches: `contained`, `privileged`, `remote` or `null`) at the moment a version is stored, using the rules in force then. An older version may therefore not match today's classification of the same files. It can be `null`. It can be `contained` where a fresh upload would be `privileged`, `remote` or `null`, which is your case. It can also be `privileged` where a fresh upload would be `contained` or `remote`, so the mismatch runs in both directions.